**Q: Some of our developers move their config directories or point npm at custom config files. Do the deny rules in Claude Code's HIPAA sample follow them?**

They don't. The denies in the HIPAA settings example from the anthropics/claude-code repository match exact names. As shipped, they leave these cases uncovered:

- a relocated `XDG_CONFIG_HOME`
- npm's `npm_config_` variables
- pointer variables such as `NPM_CONFIG_USERCONFIG` or `NETRC`

Covering the spellings your developers use is your organization's job. Do it before deployment, in the step where you extend the `Read` and `Edit` rules in `permissions.deny`, `sandbox.filesystem.denyWrite` and `sandbox.credentials` with your computers' other shells, `PATH` directories and secrets.